**Full skill content: at invocation or at startup**

The moment a Claude Code skill's complete instructions enter context depends on where the skill is used. During a regular session they wait until the user or Claude invokes the skill, and before that Claude has the descriptions that tell it which skills exist (apart from skills marked `disable-model-invocation: true`). One setup skips the wait and injects the entire skill content right at startup. That setup is a subagent with preloaded skills.